An AI security server may briefly receive requests whose signature matches the previous secret rather than the current one. In a Claude Enterprise organization using Inference hooks, that is expected just after the signing secret has been replaced. Each request is signed with one secret only, never both, so the server's verification logic must cope with these late arrivals in the period following a click on **Rotate secret**.